**Q: How much of a Claude skill is sitting in the context window at any given moment?**

That depends on which level has loaded. The skill-creator guide in Anthropic's plugin-dev plugin describes progressive disclosure, a three-level loading system that skills use to manage context efficiently:

1. **Metadata:** the skill's name and description, about 100 words, are always in context.
2. **SKILL.md body:** the instructions in the skill's required file, under 5k words, load when the skill triggers.
3. **Bundled resources:** scripts, references and assets load as needed by Claude.

Until a skill triggers, only its short metadata is present. The body arrives on triggering, and the bundled files come in only as Claude needs them.